The prototype of a library's reading-list agent was written in Python. Its backend is being rebuilt in Go while the staff portal runs on PHP, and field names pasted from the prototype don't match either SDK.

Vault and credential fields in Claude Managed Agents (beta) are cased differently per SDK. A vault holds one end user's credentials, and these names come up often:

| Python | Java | PHP | C# | Go |
|---|---|---|---|---|
| `display_name` | `displayName` | `displayName` | `DisplayName` | `DisplayName` |
| `secret_name` | `secretName` | `secretName` | `SecretName` | `SecretName` |
| `allowed_hosts` | `allowedHosts` | `allowedHosts` | `AllowedHosts` | `AllowedHosts` |
| `mcp_server_url` | `mcpServerUrl` | `mcpServerURL` | `McpServerUrl` | `MCPServerURL` |

For the first three rows, Java pairs with PHP and C# pairs with Go. The MCP server address breaks that pattern with four distinct spellings, so the Go backend writes `MCPServerURL` and the PHP portal writes `mcpServerURL`.